**Schedule of Activities (SoA): required content**

The Schedule of Activities (SoA) is Section 1.3 of the NIH/FDA clinical trial protocol template, which Anthropic's healthcare GitHub repository includes in its clinical-trial-protocol skill. According to the template, the SoA must capture the procedures that will be accomplished at each study visit and all contact with study participants, with telephone contacts given as an example. That coverage extends to any tests used for eligibility, for participant randomization or stratification, or for decisions on discontinuing the study intervention, meaning the drug, biologic or device under study.